A parent volunteer compares the sheets at two tables and sees that one has an extra challenge the other lacks, while both end the same way. She asks the teacher which parts are supposed to differ.

In math worksheets built with Anthropic's `k12-lesson-differentiation` skill, add-ons for a single tier appear as their own headed sections. The Above tier's "Go further" extension is the example given. The two closing sections, by contrast, are the same for everyone:

```markdown
## If you finish early
[`from_shared: anchor_activity` — identical block on all three tiers]

## Reflect
[`from_shared: reflect_prompt` — identical question on all three tiers]
```

A `from_shared` block pulls its content from the `shared` data common to all worksheets. That is why the early-finisher task and the Reflect question match on the Below, At and Above sheets.